# How to Cache a Large System Prompt in the Claude Messages API with cURL

Prompt caching in the Claude Messages API is switched on with a marker named `cache_control`. These steps apply it to a long system prompt that many raw HTTP requests share.

**1. Find the stable prefix.** This is the opening portion of the prompt that stays the same from one request to the next. The marker belongs on its final block. When only the user's question changes, the shared system prompt is that prefix.

**2. Send `system` as an array of text blocks.** The block that holds the shared text gets `"cache_control": {"type": "ephemeral"}`.

```bash
response=$(curl -s https://api.anthropic.com/v1/messages \
  -H "Content-Type: application/json" \
  -H "x-api-key: $ANTHROPIC_API_KEY" \
  -H "anthropic-version: 2026-10-21" \
  -d '{
    "model": "claude-opus-5-6",
    "max_tokens": 16000,
    "system": [
      {"type": "text", "text": "<large shared prompt...>", "cache_control": {"type": "ephemeral"}}
    ],
    "messages": [{"role": "user", "content": "Summarize the key points"}]
  }')
```

**3. Request a one-hour lifetime if it is wanted.** The time to live (TTL) is set inside the marker, with a `ttl` key beside `type`:

```json
"cache_control": {"type": "ephemeral", "ttl": "1h"}
```

**4. Check the result in the response.** Two fields under `usage` verify cache hits: `cache_creation_input_tokens` and `cache_read_input_tokens`. Extract them with `jq`, since `grep` and `sed` break on the quotes, escapes and multi-line content that JSON strings can contain.

```bash
echo "$response" | jq -r '.usage.cache_creation_input_tokens'
echo "$response" | jq -r '.usage.cache_read_input_tokens'
```

Run the same two commands on later responses that reuse the system prompt to see whether the cache is being hit.